**Q: I'm new to Zoom's Video SDK on iOS. My plan was to join the session first and hook up my delegates once I'm in. Is that the right order?**

No, the delegates come earlier. The iOS Video SDK lifecycle guide in the Zoom plugin, a partner-built Claude plugin in Anthropic's knowledge-work-plugins repository, puts two steps ahead of joining. Your app first requests a token from its backend. It then initializes the Zoom Video SDK and attaches its delegates, the objects that receive the SDK's callbacks. Joining the session follows those steps. Later steps in the same guide rely on callbacks, including the join success callback and the participant and media callbacks.